**Q: Small ecosystem, huh? I browsed Anthropic's example remote MCP servers and concluded that's all there is for MCP.**

The ecosystem is larger than that list. Anthropic presents those remote MCP servers, which developers connect to Claude with the MCP connector API, as examples only. Hundreds more MCP servers can be found on GitHub at https://github.com/modelcontextprotocol/servers.

MCP is the Model Context Protocol, and remote servers use it to give access to various services and tools. Wherever you discover one, the same caution applies: connect only to remote MCP servers you trust, and review each server's security practices and terms beforehand. Even the listed examples are third-party services that Anthropic does not own, operate or endorse.